**Q: I came back from a conference with a spreadsheet of attendee emails. Can the Common Room plugin for Claude work with a list I already have, or does it only search from criteria?**

It can work from your list. The Common Room plugin, a partner-built plugin in Anthropic's knowledge-work-plugins GitHub repository, includes a prospect skill with a List Mode for qualifying a list that the seller brings. List Mode applies when you paste or attach emails, LinkedIn URLs or domains instead of describing search criteria. Event attendees, webinar registrants and inbound domains are the kinds of lists it is meant for, so your attendee spreadsheet fits.